**Where does the "Co-Authored-By" line at the bottom of Claude Code's commits come from, and can I change it?**

That line is Claude Code's standard attribution, and the `attribution` setting lets you customize it. By default, commits get a git trailer such as `Co-Authored-By`, while pull request descriptions get plain text. As long as `attribution` is unset, Claude Code uses that standard attribution.

The setting takes an object with three parts that you set separately:

* `commit`: a string for the commit attribution
* `pr`: a string for the pull request attribution
* `sessionUrl`: a Boolean for the session link

You can put it in any settings file, whether user (`~/.claude/settings.json`), project (`.claude/settings.json`), local (`.claude/settings.local.json`), or managed by your organization.